The marketing director at a retailer has 10 campaign workflows ready for Claude, but the warehouse and finance staff have no use for them. The organization's owner is about to add them through the usual settings page and pauses to ask who will see them.

Added that way, everyone would. Provisioning a skill (a packaged workflow) through Organization settings > Plugins & skills gives it to the entire Claude organization.

On an Enterprise plan there is a narrower route: bundle the skills into a plugin and assign that plugin to a group. Here the owner puts the 10 marketing skills into one plugin and assigns it to the marketing group. Members of that group see the skills, and members outside it don't. Scoping skills to some users in this way is a feature of Enterprise plans.